A graduate student has spent an hour with Claude Code shaping an analysis script and now wants to try a completely different statistical method. He worries that the experiment will muddy a conversation that is in good shape.

The command `/branch [name]` creates a branch of the current conversation at this point, so he can try another direction without losing the conversation as it stands. The name is optional:

```
/branch bayesian-approach
```

Claude Code switches him into the branch and preserves the original, which he can return to with `/resume` if the new method disappoints.

Two neighboring Claude Code commands fit other goals. `/fork` runs a copy as a separate background session instead of switching him into it. `/subtask` hands a side task to a subagent that reports back into the current conversation. Because he wants to steer the experiment himself, `/branch` is the right choice.